**Textbook passage: how `determination` shapes the rest of a response file**

When a team in the Enterprise Frontier Safeguards beta finishes investigating a Safety Case (a set of messages that Anthropic asked it to review), it can report the result in a JSON response file. Four fields are always required: `schema_version`, which accepts only the number `1`; `case_id`; `submitted_at`, an ISO 8601 time with an offset such as `Z`; and `determination`, the finding for the whole case.

A cleared case needs nothing more:

```json
{
  "schema_version": 1,
  "case_id": "rvc_01Hq3Zt8KpWv5NcR2yLbXs7D",
  "submitted_at": "2026-11-25T16:02:10Z",
  "determination": "no_violation"
}
```

Adding `"policy_categories": []` is equally valid, but any category alongside `no_violation` breaks the file.

A confirmed problem reverses that rule. The last line becomes:

```json
"determination": "violation",
"policy_categories": ["cyber"]
```

The list now holds between one and four distinct categories that the team confirmed. They are drawn from the `policy_categories` of the Safety Case itself, with `other` available when none fits. A label that a Safety Case could never hold is invalid.

The sixth and last permitted field is `verdicts`, an optional list for judging messages individually. An entry carries an `item_id` and a `determination`, plus an optional `policy_category` when that message is a `violation`. Partial coverage is allowed. A `null` value, a repeated `item_id` or an `item_id` from outside the case invalidates the file.

The format is closed, so a seventh field such as a reviewer's comment makes the response invalid. The same is true of a key written twice, a size above 256 kB, content that isn't plain JSON, or encryption other than the bucket's default.